**`CLAUDE_CODE_DISABLE_NONSTREAMING_FALLBACK` and long thinking**

`CLAUDE_CODE_DISABLE_NONSTREAMING_FALLBACK`, set to `1`, changes how a long-thinking failure looks behind a Claude apps gateway. Claude Code otherwise ends the idle stream and re-sends the request without streaming. With the variable at `1`, no requests without streaming appear, and the turn ends with `API Error: Stream idle timeout - no chunks received`. The fix does not change: raise `CLAUDE_STREAM_IDLE_TIMEOUT_MS` in a gateway policy.